**`/roles` under an organization**

`GET /v1/compliance/organizations/{org_uuid}/roles` is List Compliance Roles in the Claude Compliance API. It pages through the roles defined on one organization, using the `limit` and `page` parameters that the organization users endpoint also takes. Record fields include `id` (prefixed `rbac_role_`), `name`, `description`, `created_at` and `updated_at`. Get Compliance Role fetches a single role by ID. Each of the two needs `read:compliance_org_data` on the Compliance Access Key.

```bash
curl --fail-with-body -sS \
  "https://api.anthropic.com/v1/compliance/organizations/91012d09-e48b-438e-a489-1bebfd8fa6f9/roles" \
  -H "x-api-key: $ANTHROPIC_COMPLIANCE_ACCESS_KEY" \
  -H "anthropic-version: 2026-10-21"
```